**Q: What exactly does `idle` tell me about a Claude Managed Agents session? I've been reading it as "all finished", and a colleague disagrees.**

Your colleague is right. In Managed Agents (beta), `idle` says only that the agent is waiting for input. That input may be a user message or a tool confirmation, so an `idle` agent can be stopped partway through a task until you confirm a tool call.

Two more cases break the "finished" reading. A session created without `initial_events` begins in `idle`, before anything has run. A session can also be `idle` while a workflow run is still open. A session that has completed its work does go `idle`, but the status by itself can't separate that case from the others.